The Windows build errors guide in the Video SDK skill of the partner-built Zoom plugin (GitHub repository anthropics/knowledge-work-plugins) sets out the expected layout of a Zoom Video SDK for Windows project. An `SDK/` folder holds three subfolders: `bin/` for DLLs, `h/` for headers and `lib/` for libraries. Beside `SDK/`, the project root contains the `.cpp` source file, the Visual Studio `.vcxproj` file and `config.json`.

```
YourProject/
├── SDK/
│   ├── bin/           # DLLs (copy to output)
│   ├── h/             # Headers
│   └── lib/           # Libraries
├── YourProject.cpp
├── YourProject.vcxproj
└── config.json
```